**Q: We use Claude in Microsoft Foundry. Do I just add the speed parameter to get fast mode, like on the Claude API?**

No, Foundry handles it differently. Fast mode, the faster-output option for supported Claude models, is chosen there through the deployment rather than through a request parameter. Each supported model has a separate fast mode ID that ends in `-fast`:

| Model | Fast mode model ID |
| --- | --- |
| Claude Fable 5.2 | `claude-fable-5-2-fast` |
| Claude Mythos 5.2 | `claude-mythos-5-2-fast` |
| Claude Opus 5.5 | `claude-opus-5-5-fast` |

Point your requests at a deployment of one of these IDs, and omit `speed` altogether. When porting code from the Claude API, that means two edits: remove `speed: "fast"` and target the fast mode deployment.